**Streamed turns on the SDK message thread helper**

Streaming a turn is one of the operations of the message thread helper, the SDK object that runs a conversation on a message thread (a beta Claude Messages API feature that keeps recent conversation on the server). Each stream comes with an obligation for the calling code: consume it to the end, or close it. Either action leaves the thread free for the following turn. The rule holds in every SDK that ships the helper: Python, TypeScript, C#, Go, Java, PHP and Ruby.